**How to open, route and close an MCP `events/stream`**

Push delivery in the MCP Events extension sends events to a client as they occur. These steps follow SEP-3415 as accepted (Final, created 2026-10-05); the current specification records any later changes.

1. **Send one request per subscription.** `events/stream` is a long-lived, standard JSON-RPC request with an `id`. Over Streamable HTTP it is a POST that returns an SSE response stream. Over stdio it is written to stdin.

```json
{"jsonrpc":"2.0","method":"events/stream","id":1,"params":{"name":"email.received","arguments":{"from":"*@anthropic.com","redact_pii":true},"cursor":null}}
```

2. **Read the confirmation first.** As on the core `subscriptions/listen` stream, a confirmation opens the sequence. Here it is `notifications/events/active`, with `cursor`, `truncated` and `heartbeatMs`.

```json
{"jsonrpc":"2.0","method":"notifications/events/active","params":{"cursor":"historyId_99840","truncated":false,"heartbeatMs":15000,"_meta":{"io.modelcontextprotocol/subscriptionId":1}}}
```

3. **Route by subscription ID.** Events come as `notifications/events/event`. Every `notifications/events/*` message echoes the request's `id` in `_meta`, which lets a stdio client separate concurrent streams that share stdout.

4. **Handle other notifications elsewhere.** The stream is logical: it is the sequence of messages tagged with this subscription's ID, and it carries only that subscription's `notifications/events/*` messages. Progress, logging, `notifications/tools/list_changed` and `notifications/resources/updated` are unaffected by the extension and use the core protocol's own mechanisms.

5. **Cancel in the way the transport requires.** On Streamable HTTP, abort the request stream, which is a TCP close on HTTP/1.1 and `RST_STREAM` on HTTP/2; no explicit message is needed. On stdio there is no connection to close, so send `notifications/cancelled` with the request's `id`.

6. **Recognize a graceful close.** An empty result, `StreamEventsResult`, ends the stream.